**When environment guidance matters most**

A system prompt that separates Anthropic's sandbox from the developer's own shell may look unnecessary if the code execution tool is absent from the request's tool list. In one Claude API setup it is especially important all the same. An application with a client-side shell tool gains a second place to run code whenever code execution is enabled automatically, and the tools that do this are web search and web fetch.